An unexpected scale-in can follow a poll outage in a Claude Code self-hosted environment (public beta, Team and Enterprise plans). Once all replicas of the orchestrator, the process that starts runners for queued sessions, are disconnected, a scaling query filtered by `claude_code_self_hosted_orchestrator_connected == 1` comes back empty. HPA keeps the replica count where it is. KEDA's Prometheus scaler, left at its default of `ignoreNullValues: "true"`, treats the emptiness as zero and reduces replicas. The remedy is `ignoreNullValues: "false"` on the ScaledObject, and a `fallback` replica floor can be added as well.